# Code review: two MCP servers in a TypeScript agent

**Change:** a Claude Agent SDK script (`@anthropic-ai/claude-agent-sdk`) gains two Model Context Protocol (MCP) servers, one for local files and one for the Claude Code documentation.

```typescript
import { query } from "@anthropic-ai/claude-agent-sdk";

for await (const message of query({
  prompt: "List files in my project, then explain what hooks are in Claude Code",
  options: {
    mcpServers: {
      filesystem: {
        command: "npx",
        args: ["-y", "@modelcontextprotocol/server-filesystem", "/Users/me/projects"]
      },
      "claude-code-docs": {
        type: "http",
        url: "https://code.claude.com/docs/mcp"
      }
    },
    allowedTools: ["mcp__filesystem__*"]
  }
})) {
  if (message.type === "result" && message.subtype === "success") {
    console.log(message.result);
  }
}
```

**Must fix: the allow list covers one server.** A wildcard of the form `mcp__<server-name>__*` permits all tools from the server that it names and from no other. Add the second one:

```typescript
allowedTools: ["mcp__filesystem__*", "mcp__claude-code-docs__*"]
```

**Must fix: the path is a placeholder.** `command` and `args` launch the filesystem server as a local process. Replace `/Users/me/projects` with the session's working directory. If the path doesn't exist, the server won't start.

**Approved: the HTTP entry and the loop.** An entry with `type: "http"` and a `url` is the right shape for the documentation server, and checking for a `result` message with subtype `success` is how the answer is read.

**Worth knowing: first-turn delay.** For a stdio, HTTP, or SSE server in `options.mcpServers` that has no cached tool list and doesn't supply the `permissionPromptToolName` tool, the first turn holds until the server connects or fails. The connection times out after `MCP_TIMEOUT`, which is 30 seconds by default. If a server later moves in-process as an SDK server, the first turn waits for it to connect and list its tools, and `MCP_TIMEOUT` limits each connect attempt.